**Q: Am I right that editing only the `betas` list on `anthropic_beta_deployment` updates it in place? Also, what do I do if one of the values stops working?**

You're right: changing only that list updates the resource in place. In the Anthropic Terraform provider, the optional `betas` argument is a list of strings sent in the `anthropic-beta` header. They are added on top of `managed-agents-2026-04-01`, which is always sent, and the provider's own `betas` setting, so you don't need to list `managed-agents-2026-04-01` yourself. If the API stops accepting one of the values, correct the list and then run:

```
terraform apply -refresh=false
```